**Q: Every little tweak in Claude Design has to go through a prompt and burns tokens, doesn't it? I only want to resize a few things.**

No. Claude Design has direct editing tools that let you rearrange, delete, edit text, resize, and change colors yourself, and direct edits use no tokens. Anthropic product designer Nate Parrott recommends using these tools for final touches instead of prompting for them, a practice he calls "Make the last mile manual" in his July 24, 2026 article. Tokens are only one of his reasons. He also says that small calls like sizing and alignment are better eyeballed anyway, so your resizing is the kind of change he would make by hand.